Reading rate limits takes `GET /v1/organizations/rate_limits` for the organization or `GET /v1/organizations/workspaces/{workspace_id}/rate_limits` for one workspace. Usage and cost data comes from the beta `/v1/organizations/analytics/usage` and `/v1/organizations/analytics/cost`, and usage also from the legacy `/v1/organizations/usage_report/messages`. Workspaces are managed on `/v1/organizations/workspaces`, and customer-managed encryption keys (CMEK) on `/v1/organizations/external_keys`. OpenTelemetry traces reach an observability platform by way of the telemetry destinations API. Together these are the Admin API endpoints callable on Claude Models on Google Cloud (Anthropic managed).